Months of setup shrinking to hours is how an Anthropic case study illustrates a 100x speedup in bioinformatics analysis. Two further effects are claimed there: one scientist can run several lines of research that once needed whole teams, and labs with limited resources can use cutting-edge analysis. The system credited with these changes is Biomni, an agent built on Claude by Stanford researchers.